Whether you are capping a new agent session or adjusting a cap that already exists, Claude Managed Agents (beta `managed-agents-2026-04-01`) expects identical JSON. You state the kind of cap (`"limit"`), a number of cents as an integer string, and the currency, which can only be `"USD"`. The ceiling is hard, and spending against it is counted at list price. An update to $40.00, posted to `/v1/sessions/$SESSION_ID`, looks like this:

```json
{ "budget": { "type": "limit", "max_list_cost": { "amount": "4000", "currency": "USD" } } }
```

That same `budget` key, with `max_list_cost` inside it, is what the creation body for `/v1/sessions` carries.